The command code of `ant`, the Claude Platform CLI kept in anthropics/anthropic-cli, is for the most part generated from the API spec. The repository's `CONTRIBUTING.md` says that modifications to this generated code will be persisted between generations. It also gives a warning: such edits may result in merge conflicts between the manual patches and the changes that come from the generator.